The Rate Limits API lets code read rate limits on Claude Models on Google Cloud (Anthropic managed), and its endpoints use the base URL without the workspace. Spend limits are a different feature: they exist at the organization level and the workspace level and are available in the Claude Console. The offering also supports user profiles, which serve end-customer attribution.